The new version of Claude projects, in public beta, can be turned on for a Team plan organization by an Owner or a Primary Owner. Eligible Team organizations also have a default date: the new version starts turning on by default December 9, 2026. An Owner or Primary Owner who wants it to stay off must click "Keep disabled" before that date.